**Annotated layout: an executor system prompt for coding with the advisor tool**

Left unsteered, an executor model tends to call Claude's advisor tool (beta, type `advisor_20260301` in the Messages API) too rarely in some domains, coding in particular. The executor is the model doing the task, and the advisor is the stronger model it consults. The order below aims for consistent timing and about two to three calls per coding task.

**Position 1: the timing block.** Anthropic's suggested text opens:

```text
You have access to an `advisor` tool backed by a stronger reviewer model. It takes NO parameters — when you call advisor(), your entire conversation history is automatically forwarded.
```

It goes on to request a call before writing, editing or declaring an answer, though after orientation such as locating files or fetching a source. Being stuck, weighing a change of approach and believing the task finished are its other triggers.

**Position 2: the advice-handling block, directly afterward.** Here the executor is told to give advice serious weight. It adapts only if a step fails empirically or primary-source evidence contradicts a specific claim, and a passing self-test does not count as such evidence. If retrieved data points one way and the advisor another, the executor makes one more call instead of switching silently:

```text
"I found X, you suggest Y, which constraint breaks the tie?"
```

**Position 3: your other sentences about the advisor.** Both suggested blocks precede them. One sentence you must write yourself applies when the agent has a planner-like tool, such as a todo list. It names that tool and asks for an advisor call first, so that the advisor's plan flows into it. The suggested blocks reinforce early calling but do not name your planner tools.